Some eval failures belong to the scoring and not to the Claude app being scored. The warning sign is a case that fails in each round. Suspicion should go first to the component that assigns the score, and only afterward to the prompt. Wins can be distorted as well: one measured improvement claimed at +9 points turned out to be +3 once re-graded. The check that catches such errors is a grader audit.